From which directory, or under which login, do you pause scheduled deployments during a restore of self-hosted Claude Managed Agents? The step applies to backups taken on 0.20.0 or later. For a Docker Compose stack, the directory is the old Compose directory:

```bash
docker compose exec -T postgres sh -c 'psql -U "$POSTGRES_USER" -d "$POSTGRES_DB" -c "UPDATE deployments SET paused = TRUE, next_run_at = NULL WHERE archived_at IS NULL AND NOT paused RETURNING id"'
```

For Kubernetes, the login is `<role>` and the database is `<database>`, where you execute `UPDATE deployments SET paused = TRUE, next_run_at = NULL WHERE archived_at IS NULL AND NOT paused RETURNING id;`. Hold on to the IDs in the output.